**How to prepare a cost and lifecycle plan for a Claude Sonnet 5 integration**

These steps suit a team that calls Claude Sonnet 5 through Claude Platform and needs to plan spending and upkeep.

1. **Collect the prices.** Claude Sonnet 5 has a base price of $2 per million input tokens and $10 per million output tokens. For the complete price list, open the Pricing page at https://platform.claude.com/docs/en/about-claude/pricing. It includes the batch discounts and the prompt caching rates, which matter if the workload uses the Message Batches API or prompt caching. On Claude Sonnet 5, the Batch API discount is 50% on input and output, and a cache read costs $0.20 per million tokens. Cache read prices differ by model, so look up each model that you are comparing.

2. **Understand the identifier in your configuration.** The Claude API calls this model `claude-sonnet-5`, while Amazon Bedrock calls it `anthropic.claude-sonnet-5`. The workings of model IDs, aliases and pinned snapshots are explained on the "Model IDs and versioning" page at https://platform.claude.com/docs/en/about-claude/models/model-ids-and-versions.

3. **Record the retirement horizon.** Go to https://platform.claude.com/docs/en/about-claude/model-deprecations, the "Model deprecations" page, which lists each Claude model's lifecycle status and its retirement commitment. Claude Sonnet 5 is Active (legacy) and will retire no sooner than June 30, 2027.

4. **Compare with the current Sonnet model.** Claude Sonnet 5.6 has the same $2 and $10 base prices. Its cache reads cost 5% of the base input price, compared with 10% on Claude Sonnet 5.